The previous connect token of a Docker Compose host belongs in your secrets manager before you touch the host, and it stays there until an Owner revokes it. The reason is that the storage command for a Claude Enterprise MCP tunnel replaces the stored token:

```bash
(
  sudo -v && printf 'Connect token: ' && read -rs TOKEN; echo
  [ -n "$TOKEN" ] && printf %s "$TOKEN" |
    sudo install -m 0400 -o 65532 -g 65532 /dev/stdin data/connect-token &&
    sudo ls -l data/connect-token
)
```

Run it in the deployment directory. Expect `ls -l` to report the present time and a nonzero size for the file it wrote, `data/connect-token`.